**Ranking chunks by rare terms**

In a retrieval-augmented generation (RAG) pipeline, a lexical search can return the chunks holding more instances of a query's most important terms. Reaching that final step takes three earlier ones. The question is split into individual terms, each term's appearances are counted across all documents, and the terms used less frequently receive higher importance scores. Anthropic's Claude with Google Cloud's Vertex AI course presents this four-step sequence as the BM25 (Best Match 25) algorithm.